**Q: I have a session ID and nothing else. After `docker stop`, do I also need to remove its container? Self-hosted Claude Managed Agents, Docker Compose.**

No separate removal is needed, because `docker stop` on a session's container removes it too. The session ID is enough to locate both pieces. Filter on the session label to find the container:

```bash
docker ps --filter label=cma-server.session=<session-id>
```

For the volume, list Docker's disk usage:

```bash
docker system df -v
```

Session volumes follow the pattern `<project>-ws-<session-id>`, so look for the name that ends with your ID. During a full-disk recovery, you stop the container first and delete the volume afterward with `docker volume rm <volume-name>`, which permanently deletes its files.